Marcus builds internal bots for a logistics firm. He has been pasting long notes into his prompts to explain what each helper function does and which inputs it needs. While following Anthropic's agent-sdk-workshop in Python, he looks for a proper place to keep that information.

The Agent SDK's `@tool` decorator carries it in three arguments. The first is the tool's name. The second is a description, which guides the model. The third is a schema written as Python types:

```python
@tool(
    "send_slack_message",
    "Send a message to a Slack channel. Use for notifications and alerts. "
    "Returns confirmation, does not wait for replies.",
    {"channel": str, "message": str},
)
```

Marcus's explanation of purpose moves into the description string. His list of inputs becomes the schema, where each key is an input name and each value is a type such as `str`.